**Q: In the Claude Cookbook's combined demo, compaction has the lower trigger. Doesn't that mean compaction goes first?**

Not in that demo. The guide (March 20, 2026) set the tool-result clearing trigger (`clear_tool_uses_20250919`) at 200,000 input tokens and the compaction trigger (`compact_20260112`) at 180,000. Both sit above the roughly 167K tokens of the first batch of file reads, so neither fired then. The second batch pushed context to about 330K tokens, past both thresholds. Clearing fired first and dropped the earliest file reads, and compaction then summarized what clearing left.

The run used the Claude API betas `context-management-2025-06-27` and `compact-2026-01-12`. Its thresholds were tuned so that clearing, compaction and the memory tool would all activate in one session, and they are not a production recommendation.